Hannah runs build infrastructure and is setting up Claude Code on her company's automation machines. A colleague handed her a rule ID for federated sign-in, she put it in the environment, and she suspects the setup is only half done.

She is right. For Workload Identity Federation in Claude Code, two environment variables are set together. `ANTHROPIC_FEDERATION_RULE_ID` holds the federation rule ID, and `ANTHROPIC_ORGANIZATION_ID` holds the organization ID. Hannah adds the missing one before launching:

```bash
export ANTHROPIC_FEDERATION_RULE_ID="<federation-rule-id>"
export ANTHROPIC_ORGANIZATION_ID="<organization-id>"
claude
```

A third variable matters in one case. If the federation rule is scoped to more than one workspace, she also sets `ANTHROPIC_WORKSPACE_ID` so that the token exchange knows which workspace to target.